**Q: Can the status line go red when someone is near their budget? Bold would be nice too.**

Red works, but bold doesn't. In Claude Desktop on third-party (3P), status line text is gray by default, and your program changes the color by printing ANSI codes. Codes `31` to `36` and `91` to `96` show red, green, yellow, blue, magenta, and cyan. Code `0` or `39` returns the text to gray. Other colors show as gray, and codes such as bold have no effect. This shell line prints the percentage in red and the rest in gray:

```sh
printf '\033[31m82%%\033[0m of $500 used this month\n'
```